**Q: More granular is better, I figured, so I'm designing our schema with a Claude user profile column on the `employees` table of each client company. Sound right?**

Put the column on the company record. Claude API user profiles, the `uprof_` IDs created through `POST /v1/user_profiles` to attribute requests to your end customers, are meant to match the customer. When that customer is a company, it gets a single profile, regardless of how many people work there. Register the company once, keep the ID on its row, and send that same ID in the `anthropic-user-profile-id` header for every request made for the company, whichever employee triggered it. Adding a new person at an existing client should not create another profile.